**Q: srt keeps write grants between sessions on Windows. Am I right that a session in project A still can't write into project B's folder?**

You are. In the Windows (alpha) sandbox of Anthropic Sandbox Runtime (srt), every kept `allowWrite` root is tied to an identifier of its own, and only a session given that root carries the identifier in its token. A session can write only the roots in its own `allowWrite`.

Reads are not separated this way. Until the grant is removed, any sandboxed session can read a kept root, whether or not the root is in its lists. That includes sessions started by other users of the same computer, because there is one sandbox account and group per machine. Those sessions can read the root but cannot write it.